**Q: If the claude-for-legal DPA review finds an earlier triage on the counterparty, how does that show up in the memo?**

The privacy-legal dpa-review skill tells Claude to cite the prior output in its review of the Data Processing Agreement (DPA), giving the date and risk level, and to state whether the review agrees or departs. It supplies two templates:

> "Prior triage ([date]) rated this [risk level] and conditioned approval on [X]. This DPA review is consistent with that finding."

> "Prior triage ([date]) rated this [risk level]. This DPA review departs from that finding because [reason — new facts, different scope, contract term that changed the picture]."

A departure therefore comes with a stated reason.